**One object between the chat interface and Claude**

Interface code in Anthropic's Python customer support example never talks to the Anthropic SDK directly. It passes each customer message to an object that built its own `Anthropic()` client after `load_dotenv()` ran and that records the dialogue in `session_state.messages`:

```python
self.session_state.messages.append({"role": "user", "content": user_input})
```

That line opens `process_user_input`, the method for incoming input, which relies on a second main method, `generate_message`, to call the Claude API. Both belong to the `ChatBot` class, defined in `chatbot.py`.